`xhigh`, `medium` and `low` are effort levels that fit different kinds of work on Claude Fable 5, where effort controls the trade-off among intelligence, latency and cost. Reserve `xhigh` for the most capability-sensitive workloads. Choose `medium` or `low` when the work is routine. Those lower settings still perform well on Claude Fable 5, and they often exceed the performance that prior models reached at `xhigh`.